An attorney juggling several deals has notes for one that override the team's usual positions. She wants an approval request for that deal to use those notes, and she wants to know where the draft will be saved.

With matter workspaces enabled, meaning separate context and folders per matter, the escalation-flagger skill in Anthropic's commercial-legal plugin (anthropics/claude-for-legal) covers both. It has Claude load the active matter's `matter.md` for matter-specific context and overrides, and write outputs to that matter's folder:

```
~/.claude/plugins/config/claude-for-legal/commercial-legal/matters/<matter-slug>/
```

The skill also tells Claude never to read another matter's files unless `Cross-matter context` is `on`. With that setting anything other than `on`, her other deals' files are off limits. None of this applies when `Enabled` under `## Matter workspaces` in the practice-level CLAUDE.md is `✗`, the default for in-house users.